**Q: I've used heavy graph layout algorithms before, so I'm curious. What does the auto-layout in the Playground plugin's concept maps actually compute?**

It is a force-directed layout built as a simple spring simulation, as described in the concept-map template of the playground skill in Anthropic's anthropics/claude-plugins-official repository. Two forces act on the nodes. Repulsion applies between all pairs of nodes and pushes them apart, while attraction applies along edges and pulls connected nodes toward each other. The simulation iterates 100-200 times with damping. Note the difference in scope: every pair of nodes repels, but only nodes joined by an edge attract. Users run it from the auto-layout button among the playground's actions.